**Tool call timeout and `MCP_TOOL_TIMEOUT`**

`MCP_TOOL_TIMEOUT` configures the tool call timeout in Claude Code, meaning how long a call to an MCP server's tool may last. It is the Claude Code side of a limit that works differently elsewhere. In claude.ai and Claude Desktop, the timeout is 240 seconds, and it applies per tool call. A server that serves as a Claude connector on all of these surfaces has to keep its call durations within each one's limit.